Farah finished linking Claude to her school district's Google Cloud project and put the link in a brand-new group. In Slack, Claude still has no access in any channel.

That follows from how Claude Tag handles bundles. A Google Cloud connection lives in an access bundle and applies wherever that bundle applies. In the **Connect a Google Cloud identity** dialog, the admin either picks one from the **Access bundle** list or creates one: click **New bundle** if the dialog shows it, enter a **Bundle name**, and click **Create bundle**. Clicking **Connect identity** then creates the connection in that bundle.

A bundle created in this dialog applies nowhere until places are chosen for it, and that is Farah's missing step. After she chooses them, Claude uses the identity in those channels, within the limits for channels with guests and Slack Connect channels.